# How to turn on the built-in browser from the Enterprise Admin Console (Claude Desktop 3P)

The built-in browser lets Claude work with web pages inside Claude Desktop on third-party (3P) during tasks and Code sessions. If your organization manages the app from the Enterprise Admin Console, you configure this browser in the console and not with configuration keys.

1. Sign in to claude.ai and go to **Organization settings**. In the **Desktop 3P** section, open the **Capabilities** page.
2. Find **Built-in browser** and switch on **Allow the built-in browser**. Users get the change once they restart Claude Desktop.
3. Let traffic to `releases.claude.com` through your firewall. The site safety check, which compares public website addresses with Anthropic's site safety list, needs it.
4. Under **Browser site permissions**, click **Manage site permissions**. Pick one of two modes: Claude acts on every site except those you block, or Claude acts only on the sites you allow. Enter the sites in that same dialog.

Two properties of step 4 matter in daily administration. First, edits to site permissions apply without a restart, unlike the switch in step 2. Second, the permissions are shared with Claude in Chrome, Anthropic's browser extension, so a site you allow or block here is allowed or blocked there too.

**Check before updating.** If you chose to let Claude act only on allowed sites, review that list before your devices move to Claude Desktop 20.12914.0 or later. Starting with that version, Claude can open those sites in the built-in browser even when your allowed egress hosts don't include them.